The Mojo — Pocket Capture connector in the Claude marketplace, which works with a user's own field lead capture, provides 16 tools. Its listing names them as follows:

```
capture_point_stats
capture_velocity
create_draft
data_quality
get_creation_contract
get_draft
get_lead
list_capture_points
list_drafts
list_forms
list_tasks
plan_for_goal
search_leads
setup_health
unused_capabilities
who_to_follow_up
```